"Can't reach" is a message that a widget's card may show for a connector (a connected app) that the user added themselves. It concerns custom widgets in Claude for iOS, which Claude makes in a chat and which are in beta on the Pro, Max, and Ultra plans. The fix is to give the connector a short, plain name and try again. Separately, some custom widgets can't use sites that need a key.